**If the Migration to AWS plugin gives me a cost figure today, I shouldn't treat it as locked in for later, should I?**

Correct, you should not. The Migration to AWS plugin, listed in the Claude plugin marketplace on claude.com, takes its AWS pricing from what is currently published. The listing attaches a warning to this: "AWS pricing is based on current published pricing and may vary over time." An estimate therefore reflects the published prices at the time it was produced, and those prices can be different by the time you act on the comparison.